**My CSV export has shuffled columns**

*I take the JSON from `claude-sonnet-5-6`, grab the values in sequence and write a row. It worked with JSON outputs, then broke when I added optional fields and moved one flow to a strict tool. Isn't order always fixed by the schema?*

Only partly. Claude structured outputs treat order in three ways:

* In JSON outputs, required properties follow the order of your schema's `properties`.
* Optional properties can, with most schemas, land in any position.
* In strict tool inputs (tools with `strict: true`), properties can come in any order.

Both of your changes left the case where order is kept. Define the column list in your code and look up each value by its key instead of its position. Some rules differ on Claude 5.5 and earlier models.